**Fixing Compile Errors in a Pasted Claude Files API Snippet (Java)**

Suppose the lines below were pasted into a fresh Java class that already has a Claude SDK `client`. They upload a PDF to the Claude Files API and build a document block, the piece of a message that refers to the file. The compiler reports four unknown symbols.

```java
FileMetadata meta = client.files().upload(
    FileUploadParams.builder()
        .file(Paths.get("/path/to/doc.pdf"))
        .expiresInSeconds(86400L)
        .build());

DocumentBlockParam doc = DocumentBlockParam.builder()
    .fileSource(meta.id())
    .build();
```

Resolve them one at a time.

1. `FileMetadata`, the upload's result, comes from `com.anthropic.models.files.FileMetadata`.
2. `FileUploadParams`, the upload's request, comes from `com.anthropic.models.files.FileUploadParams`.
3. `DocumentBlockParam` belongs to a different package: `com.anthropic.models.messages.DocumentBlockParam`.
4. `Paths` is not an SDK class at all. Import `java.nio.file.Paths`.

With the imports in place, confirm the SDK version. The Files API has left beta, so the snippet rightly omits `files-api-2025-04-14`, the header that the API used during its beta. Calling `client.files()` this way requires SDK 2.56.0 or later.

Before running the code, look at the line that sits after `.file(...)` and ahead of `.build()`. The call `.expiresInSeconds(86400L)` gives the file 86,400 seconds, which is one day, measured from the upload. If the snippet's author wanted a day and you need a month, edit the number now, because the value cannot be altered once the file is uploaded. The setting governs when the file expires and should not be read as a guarantee that the file is deleted.